**My OCSF converter for Compliance API Security posture activities drops fields it doesn't know and writes nulls for empty ones. Any problem with that?**

Both behaviors need changing. Under the mapping to the Open Cybersecurity Schema Framework (OCSF) 1.6.0, any field without an OCSF attribute is kept in the `unmapped` object, using the name it has in the Activity Feed. That rule covers fields your handler has never seen, so pass unrecognized fields into `unmapped` too. The `organization_id` field shows the pattern, since it is stored as `unmapped.organization_id`.

Empty values are handled by omission. If a field is missing from the activity or is `null`, skip the matching OCSF attribute entirely. An attestation activity with a `null` `review_date`, for example, produces an event with no `entity.data.review_date`.